**How the Tres Finance ERP rule engine assigns accounts**

On the Tres Finance platform, ERP rules map crypto transactions to accounts in an organization's chart of accounts. The tres-erp-rule-suggestions skill in the TRES Finance plugin for Claude Code describes how the engine evaluates them.

A transaction is not limited to one rule. It can match several, each setting different account fields, and the engine accumulates accounts from all the matches. One transaction might take its `inventory_account` from an asset rule, its `income_account` from a tag rule, and its `fee_account` from a wallet rule. When two matching rules set the same field, the more specific rule, meaning the one with more conditions, takes precedence over the broader one.

This behavior lets rules be organized as five layers:

1. **Default layer:** the catch-all fallback for all account fields.
2. **Inventory layer:** per-asset or per-wallet rules that set `inventory_account`.
3. **Behavioral layer:** tag rules that set income or expense accounts according to transaction type.
4. **Fee/Gain-Loss layer:** rules that set the fee, gain and loss accounts.
5. **Override layer:** narrow rules on specific combinations, for edge cases.

An integration may have only one default rule. It carries `type: "DEFAULT"` in the `upsertRule` mutation that applies rules, and it is marked `"is_default": true` in `rules.json`, the file where the skill records approved rules.

The inventory layer has its own warning. The skill says an inventory rule should target exactly one asset class by default, because several classes in one rule will break reconciliation. The exception is an explicit client request with a clear reason. Low-volume related assets that do not merit their own rule are handled by the default catch-all.